**`client.Beta.Sessions.Events.ListAutoPaging` (Go SDK, Claude Managed Agents)**

`ListAutoPaging`, in the Go SDK's beta namespace, polls the events of a Managed Agents session. Given a context, the session ID and `anthropic.BetaSessionEventListParams{}`, it returns an auto-paginating iterator. `Next()` advances it, and `Current()` yields the event, with fields such as `Type` and `ID`. Call `Err()` once the loop has ended to catch a failure.

```go
iter := client.Beta.Sessions.Events.ListAutoPaging(ctx, session.ID, anthropic.BetaSessionEventListParams{})
for iter.Next() {
    event := iter.Current()
    fmt.Printf("%s: %s\n", event.Type, event.ID)
}
if err := iter.Err(); err != nil {
    panic(err)
}
```